Claude in Microsoft Foundry, hosted on Azure, lets the customer choose where inference is processed. Inference is the step in which the model takes a request and produces its response. Among the choices is a US data zone, which Anthropic offers for teams with data residency requirements, meaning rules about where their data is handled.